**Implementing `zoom` in your desktop environment**

`zoom` is executed by your application, like every member of `computer_toolset_20260801`, the Claude API computer use toolset. The handler captures only the rectangle in `region` at the display's full resolution, scales it to fit within the dimensions you normally use for screenshots, keeps the aspect ratio, and returns an image.

```json
{
  "type": "tool_use",
  "id": "toolu_01Kf7k2WpB4zQx6sC9dR3hTf",
  "name": "zoom",
  "toolset_name": "computer",
  "input": { "region": [100, 200, 400, 350] }
}
```

The result lets a model such as Claude Opus 5.5 read line numbers, tab titles or sidebar file names that blur in a downscaled screenshot.